An online auction house runs Claude from services written in several languages. An engineer is writing shared notes on how each service should save "which backup model are we on" to the database, and the accessor from one language doesn't compile in the next.

The value to save is the index of `BetaFallbackState`, which the Claude SDKs' client-side fallback middleware (beta) uses to hold the position of the fallback entry that took over after a refusal. The state is in memory only, so the index is stored and then set on a new state. Each SDK spells it differently:

| SDK | Index |
| --- | --- |
| Python, TypeScript, PHP, Ruby | `index` |
| C# | `Index` |
| Go | `Index()` and `SetIndex()` |
| Java | `index()` |

The Rust SDK and the `ant` CLI have no such middleware. Using a state with a shorter fallback list raises an error.